Mei, an executive assistant, has a calendar reminder to update the team's decision log at the end of each day. She wants the update to happen without the reminder, though she usually shuts her laptop when she leaves.

A scheduled task in Claude Cowork runs work on a recurring timetable, such as every weekday at 5pm. Mei can create one in two ways: she asks Claude to set up a scheduled task, or she opens Scheduled in the sidebar.

Her laptop habit matters because the log sits in a folder on her computer. To use a folder on the computer during a scheduled task, she must keep the computer on and awake with the Claude desktop app open, so that Claude can access the folder. Mei therefore picks a time when her laptop is running with the app open.